A runbook is being drafted at an online counseling service so that any admin can prepare for added Claude safeguards. The service has a Business Associate Agreement (BAA) with Anthropic and Legacy Zero Data Retention (ZDR), and the draft says to register all existing organizations the same way.

That step needs a warning for Enterprise Frontier Safeguards (EFS), in beta on Claude Platform. With both a BAA and Legacy ZDR, the current organization might already hold protected health information (PHI). It must stay free of the no-PHI record, which Anthropic keeps when a customer confirms in the Verification Portal that an organization doesn't process PHI. The runbook gains three rules for that organization:

- Don't answer **No** to its PHI question.
- Don't link it from another organization.
- Don't request the record.

EFS goes in a new organization, arranged with the Anthropic account team before accepting the terms.